Requests from a Java subtitle-polishing service started carrying two values in their `anthropic-version` header right after an SDK upgrade. The team's own code hadn't changed. It has an interceptor, a hook that rewrites outgoing requests, containing this:

```java
request.toBuilder()
    .putHeader("anthropic-version", version)
    .build();
```

The timing of the SDK's default header is what moved. In v2 of the Claude API Java SDK, the backend added the default `anthropic-version` header after interceptors had run, so the interceptor never saw it. In the release for API version `2026-10-21`, the client adds that default before interceptors run. The header is already on the request when the subtitle service's hook executes, and `putHeader` adds a second value next to the first.

An interceptor that sets its own version should call `replaceHeaders("anthropic-version", version)` in place of `putHeader`. Interceptors can also now read the default header on the requests they receive.